"Architectural insurance" is the phrase for requirements that shape design decisions today although nobody is building them yet. In specs written with Anthropic's product-management plugin, these are the P2 items, or Future Considerations. The tier above them, P1 (Nice-to-Have), is meant for work the team confidently expects to build soon and should not turn into a wish list. Both pieces of guidance come from the plugin's write-spec skill in the knowledge-work-plugins repository.